The Zoom classic OAuth scope `phone:write` includes messaging and fax among its associated APIs. According to the classic scopes reference in the Zoom plugin for Claude (`partner-built/zoom-plugin` in anthropics/knowledge-work-plugins), three such APIs are listed under it: "Post SMS message", "Send fax" and "Upload fax file". The same reference summarizes the scope, which is a permission that a Zoom app requests, as "View and manage your phone information".